**I have an AWS account and working credentials. Can I start calling Claude on Amazon Bedrock right away?**

One step comes first: requesting access to the models. Sign in to the AWS Console, go to Bedrock > Model Access, and request access to Anthropic models there.

Also check your region before you build anything around a particular Claude model. Anthropic model availability on Amazon Bedrock varies by AWS region, so a model offered in one region may be missing from another. AWS keeps the latest information in its Bedrock documentation on model availability by region, at `https://docs.aws.amazon.com/bedrock/latest/userguide/models-regions.html`.